The daily check in Enterprise Frontier Safeguards (beta) is Anthropic's once-a-day check of customer-owned storage, the buckets customers supply themselves. It covers each bucket that a workspace uses and each bucket whose status is **Draining**, meaning a workspace used it before but none does now. Anthropic also checks a bucket before a workspace first uses it. A pass has a limit: the daily check can succeed while the bucket's IAM roles for Transcripts and Safety Cases fail.